By Friday, Ingrid, who leads a hospital facilities team, can't find Monday's briefing. One agenda is on her desktop, another in downloads, and her notes are somewhere else, so reviewing the week means a scavenger hunt.

For week-ahead prep in Claude Cowork, the fix is a folder named Week-of-<date>, set as the working folder. Ingrid creates one and points Claude at it, so Cowork's chat bar shows:

```
Planning / Week-of-2026-04-27
```

The week-ahead doc, each meeting's agenda and any prep notes she adds through the week all land there together. A folder like this might hold week-ahead.md, staff-meeting-agenda.docx and open-items-carryover.md. Because the briefing, agendas and her notes accumulate in one place, her Friday retro, the end-of-week look back, can read straight from it.